# How to set up Claude Code in a JetBrains IDE

Claude Code, Anthropic's command-line coding tool, connects to JetBrains IDEs through a dedicated plugin. The plugin supports most JetBrains IDEs, among them IntelliJ IDEA, PyCharm, Android Studio, WebStorm, PhpStorm and GoLand, and it adds features such as interactive diff viewing and selection context sharing.

Setup has two parts because the plugin carries no copy of the CLI. It starts the `claude` command in the IDE's integrated terminal and connects to it, so the CLI and the plugin both have to be present.

1. **Check your account.** Any paid Claude subscription works (Pro, Max, Ultra, Team or Enterprise), and so does a Claude Console account. You don't need an API key.
2. **Install the Claude Code CLI** if it isn't on your machine yet.
3. **Install the plugin.** Get the Claude Code plugin from the JetBrains Marketplace, then restart the IDE. Anthropic submits the plugin for publication there, but the Marketplace is third-party software that Anthropic doesn't endorse, maintain or audit.
4. **Start Claude Code.** Open the IDE's integrated terminal and run:

```bash
claude
```

The first run prompts you to log in. Starting from the integrated terminal makes all integration features active.

You can also work from a terminal outside the IDE. In that case, run `claude` in the directory of your IDE project, enter `/ide`, and pick your IDE from the choices. A message like `Connected to IntelliJ IDEA.` tells you that the connection succeeded.